Hannah administers her company's Claude organization and has kept one cautious repository in a mode where Claude helps only on request. Developers there have just listed their dependency bot and expect a comment on its pull requests to be enough.

It takes a settings change. For PR Steward, which pushes fixes to pull requests, to start on a listed bot's pull requests, either by itself or when someone asks, the repository's **Steward** option must be **On** or **On (including drafts)**. Hannah goes to **Organization settings > Claude Ship**, clicks **Edit** beside the repository, and picks one. This requires the Owner role or the Claude Ship Admin permission.

She should warn the team about a side effect. With either option, PR Steward also starts by itself on people's eligible pull requests in that repository, so the change reaches beyond the bot.